**Am I supposed to archive the threads that a Managed Agents workflow spawns? My attempt returned 400.**

You don't need to do anything with them. In Claude Managed Agents (beta), a workflow run executes a program written by the agent, and the server creates session threads for the run's agents as needed. The server also archives those threads itself.

If you try to archive one while its run is open, the response is a 400 with `error.details.error_code: "workflow_run_open"`. Waiting for the run to go idle doesn't help, because an open run blocks the request whether it's running or idle. The only exception is a thread that the server has already archived. You can leave run threads out of your own archiving code.